Secret credentials never appear in the Claude Compliance API's record of an update to a self-managed GitLab configuration; the record shows only whether they were replaced. For the access token, that answer is the optional boolean `access_token_updated`, and the optional boolean `custom_ca_certificate_updated` is defined alongside it. A `hostname` in the record does not signal a change, since the GitLab instance's hostname is immutable and is there as context. The activity is `gitlab_configuration_updated` in `GET /v1/compliance/activities`.